**SOSL search terms: escaping and multi-word matching**

A SOSL search term is the text inside the braces of `FIND {term}` in a Salesforce search. According to the API reference in the `salesforce-api` skill of Anthropic's claude-tag-plugins repository, each of these characters must be escaped with `\` when it appears in the term:

```
? & | ! { } [ ] ( ) ^ ~ * : \ " ' + -
```

Several words in one term are combined with AND. Matching either word requires an explicit `OR`.

```
{acme west}       AND
{acme OR apex}    OR
```